**Q: I thought an Agent Skill served over MCP could only have one SKILL.md anywhere in its tree. Is putting a second skill in a subfolder invalid?**

It's valid. SEP-2640, the Model Context Protocol (MCP) Skills Extension proposal (created 2026-04-23, Final), lets skills nest: a `SKILL.md` MAY appear in a descendant directory of another skill.

The inner skill obeys the same rules as any other. Its directory name is its `name`, and the enclosing skill's path becomes part of its organizational prefix, meaning the path segments before the name. As an illustration, a skill named `rebase` directly inside `git-workflow` would be addressed as:

```
skill://git-workflow/rebase/SKILL.md
```

Here the prefix is `git-workflow` and the name is `rebase`. Activating the nested skill requires its own fresh, explicit user consent.